**Q: We have Anaqua connected. My understanding is that if the ip-legal portfolio register and Anaqua disagree, Anaqua's data overrides. Correct?**

Yes. When an IP management system such as Anaqua or CPA Global is connected, the `/ip-legal:portfolio --update` skill in Anthropic's claude-for-legal repository tells Claude to pull the latest docket, reconcile it with the register (the skill's own list of assets in `portfolio.yaml`), and flag mismatches. The rule is that "the system of record wins," so the register is updated to match the IP management system. The instructions also cover the opposite gap: anything the register had that the system lacks is surfaced to you.